`event_start` and `event_delta` are the preview events of Claude Managed Agents live previews, which deliver assistant text incrementally during generation. They are unusual in two ways. Their names are the single exception to the `{domain}.{action}` convention followed by event types such as `agent.message` and `session.status_idle`. They are also stream-only, so `GET /v1/sessions/{id}/events` never returns them.